Directory traversal and command injection are two risks that an MCP server should guard against, the first by sanitizing file paths and the second by preventing injection in its system calls. The server should further check the sizes and ranges of parameters, validate URLs and external identifiers, and apply schema validation with Pydantic/Zod to every input. Together these make up the input validation list in `mcp_best_practices.md`, the mcp-builder skill's reference in Anthropic's anthropics/skills GitHub repository.